**Handoff memo to the workstation network team: sign-in egress for Claude Code operators**

We are deploying a Claude Code self-hosted environment, which runs cloud sessions on runners in our network (public beta, Team and Enterprise plans). The operators will run interactive `claude auth login` from their workstations, so these requests concern your rules and not the session containers, whose egress we manage separately.

**The sign-in itself** passes through three hosts:

```text
claude.ai
claude.com
platform.claude.com
```

**For a claude.ai account**, the browser used for sign-in loads more. The first host below serves scripts, and the other four serve browser checks:

```text
assets-proxy.anthropic.com
hcaptcha.com
*.hcaptcha.com
captcha.claudeusercontent.com
challenges.cloudflare.com
```

**With single sign-on (SSO)**, the login completes only if the machine where the browser runs can also reach these:

```text
api.workos.com
sso.claude.com
```

One more domain is conditional. Please ask the identity team for the redirect URI or Assertion Consumer Service (ACS) URL in the identity provider's SSO settings for Claude. Should that address be on `auth.workos.com`, add it to the list.

You may notice `claude.com` in our session-container rules too, next to `code.claude.com`, both on port 443. It has a different job there. During sessions, those two hosts serve documentation lookups by the built-in claude-code-guide agent and pre-approved WebFetch requests. If we block them for sessions, only documentation lookups are affected. On the machines used for `claude auth login`, however, `claude.com` is part of the sign-in path and needs to stay reachable.